An application may receive a Claude API response in which a web page was requested but never fetched. That happens when Claude asked for the fetch in the same parallel group as a tool that the application runs itself, such as a custom `run_command`. The API gives the developer's code the first move and postpones its own work until the client's `tool_result` blocks arrive in the following request. The postponed `web_fetch` call is a deferred server tool call.